**Equal-length pieces and what they cost**

Cut a 325-character document into 3 pieces of about 108 characters each, and a word such as "significant" can end up as "signific" in one chunk and "ant" in the next. Broken words, context lost from neighboring text and related content scattered over several chunks are the price of the simplest way to prepare text for Retrieval Augmented Generation (RAG). In exchange, splitting by approximately equal character or word count takes little effort to build and holds up across document types. Claude Academy's "Claude with Amazon Bedrock" course names this method size-based chunking.